Subdomain spoofing and ambiguous addresses can lead a user to open a malicious link without realizing it. A Model Context Protocol (MCP) client counters the first by making the URL's domain stand out, and counters the second by warning about URIs that look suspicious, with Punycode as the named sign. Each defense is a SHOULD in the MCP 2026-07-28 specification's safe URL handling rules for URL mode elicitation, where a server asks the user to visit an external URL.